A regional manufacturing manager oversees three factories with different shift patterns and machines, and she dreads sitting through the same setup questions three times. Step 6 of the `onboarding` skill in the Claude for Manufacturing plugin confirms whether there is one plant or several. Four groups of settings are site-scoped, meaning they belong to an individual site: time, vocabulary, capability and machining data. The skill tells Claude to ask those groups per site and to offer inheritance, so that a site can take on values already captured, rather than repeating the interview. The inheritance rule itself is written in `reference/config-profile.md`.